Some portfolio problems go beyond a list of upcoming dates. Owners may be recorded inconsistently, registrations may have gaps, marks may be unwatched, and a US mark nearing its §8 Declaration of Use may raise use-in-commerce questions. A check of these four items, along with deadline hygiene and the expiration horizon, is what the portfolio skill in Anthropic's claude-for-legal ip-legal plugin performs when invoked as `/ip-legal:portfolio --audit`.